"Why do we need AI Fluency?" is a lesson in the Claude Academy course "AI Fluency: Framework & Foundations", whose address uses the slug `ai-fluency-framework-foundations`. The lesson is built around a video. That video takes up two connected questions: what it really means for a person to be "fluent" with AI, and why being fluent matters.